The Sprinto plugin's listing in the Claude marketplace carries a trust warning below its tool list: "Only use plugins from developers you trust." The stated reason is that Anthropic does not control which tools developers make available. The listing adds that Anthropic cannot verify that those tools will work as intended or that they won't change.